The Claude Code warning containing `reads as <N> tokens, so Claude Code treats it as the 100k minimum` refers to the value of `CLAUDE_CODE_AUTO_COMPACT_WINDOW`, the variable that sets the compaction threshold. It means the session is not using that value as written. The window in effect is 100,000 tokens or the model's context window, whichever is smaller. Set the variable to at least `100000`, such as `200000`. If `200` was meant as thousands, write `200k`, a suffix form available on v2.1.304 or later.